**Our team practically lives in Slack and I lose half my morning scrolling through channels to figure out what happened. What is the Slack plugin for Claude Cowork supposed to help me do with all that chatter?**

According to its listing in the claude.com plugin marketplace, the Slack plugin helps with both reading and writing. For reading, it lets you surface insights from live conversations, synthesize channel activity, analyze discussions and identify key themes. For writing, it lets you draft structured updates. The listing places this work inside your team's collaboration environment and says you can do it without leaving your workflow. For your mornings, synthesizing channel activity and picking out key themes are the closest match.